Two weeks after rushing through the short setup of her regulatory monitor, a solo practitioner finds that its digests feel off. She wonders whether she has to begin again from nothing.

She does not. The `regulatory-legal` plugin from the anthropics/claude-for-legal repository anticipates this in the message that closes the quick start path of its cold-start interview. That message says that when a skill's output feels off, the cause is usually a default that should be tuned, and that the skill will tell her which one. Quick start leaves defaults in place for materiality threshold, digest cadence and policy library structure.

To do the whole interview, which she can run at any time:

```
/regulatory-legal:cold-start-interview --full
```

To redo just one part:

```
/regulatory-legal:cold-start-interview --redo <section>
```